**Which numbers are real in the tool search demo**

Stock prices, exchange rates and news items in the Claude Cookbook's "Tool search with embeddings" recipe, published November 24, 2025, are not live data. The Python code behind `get_stock_price`, `convert_currency` and `get_market_news` fills JSON strings with random or placeholder values. `calculate_compound_interest` does real arithmetic on its inputs, where `n` is the number of compounding periods per year:

```python
final_amount = principal * (1 + rate / 100 / n) ** (n * years)
```

Unknown tool names get a generic `"status": "executed"` response. All of this lives in `mock_tool_execution`, which a production application replaces with calls to actual APIs or services.